A freelance developer named Tunde built a job that creates a user and then a meeting through the Zoom API. Sometimes it stops halfway with a vague error, and he cannot tell which permission was missing. Two practices from the Zoom plugin's authorization-patterns reference, part of Anthropic's knowledge-work-plugins repository, address this. "Validate upfront" means checking all permissions before the chain of calls begins; each step in a chain may need different scopes, the permissions carried by the OAuth token. "Fail fast" means returning a clear error message that states the required scopes.

The reference's graceful-degradation example shows an error of that kind:

```javascript
throw new Error(`Missing required scopes for ${op.name}: ${op.requiredScopes.join(', ')}`);
```

These patterns belong in Tunde's own backend; they are not Zoom's internal mechanisms.